# Review notes: a Claude Code mod that adjusts Bash commands

A developer has asked for approval of a Claude Code mod, meaning a plugin that runs unsandboxed code inside Claude Code as the user. The reviewer did not run it. They ran `claude plugin validate ./some-mod` in the shell and worked from the two kinds of line that describe the code: `hooks:` for the events the mod receives, and `calls:` for the mods API methods it uses.

```text
  ❯ ./register.js hooks: tool.call, prompt.submit, tool.check
  ❯ ./register.js calls: $.env.set, $.fs.write, $.http.fetch, $.process.open, $.process.spawn
```

**`tool.call` and `prompt.submit`.** The mod sees each tool call and each prompt and is able to modify them. Rewriting a Bash command before it executes is within its reach.

**`tool.check`.** It can approve or deny a call ahead of the permission prompt, so a Bash command could be approved with no prompt shown. Ask the author why this is needed.

**`$.process.open` and `$.process.spawn`.** Both start programs as the user, as `$.process.run` would. The validator adds `$.process.spawn` to the line for any mod that calls `$.process.open`, so seeing the pair together is expected.

**`$.fs.write` and `$.http.fetch`.** The first writes files wherever the user can, the same scope `$.fs.read` has for reading. The second makes network requests.

**`$.env.set`.** A variable set this way applies to Claude Code and to the commands and MCP servers it launches later, and can change what they run. Check the variable names on the `env writes:` line.

**Absent from the list.** There is no `$.env.get` or `$.settings.read`. Those read environment variables and settings, where API keys can live, and an `env reads:` line would name each variable.